Picture a research subagent in a Claude Managed Agents (beta) multiagent session that has one tool call refused by the server, receives an error tool result and carries on working, while the primary thread shows no trace of the call. To see the refused call, a developer has to read that subagent's own thread stream, the only place where the event and the error result appear. This is the expected outcome of a server denial under the `auto` tool permission, because such denials are never cross-posted to the primary thread.